**Why one ledger helps with 1099s and another does not**

Building a 1099 list requires payee-level data. MYOB has none for contractors or vendors: it offers read-only profit and loss figures going back three financial years, which limits it to the quarterly estimated tax calculation. Xero serves both jobs, giving the profit and loss report for estimates, per-contact bills and payments for the payee list, and, where the organisation is in the US, a 1099 report summary that yields the year-end result in a single read. These roles are assigned in `tax-season-organizer`, a skill in Anthropic's small-business plugin.